A user unsure what to ask of the Monta plugin for Claude can call up an overview of its capabilities, arranged by area and accompanied by example prompts. The plugin connects Claude to Monta's hosted MCP server for EV charging work, and the command that displays this overview is `/help`.